`Credentials.New` creates a credential on a Claude Tag bundle. In the Anthropic Go SDK the beta method lives at `client.Beta.Organization.ClaudeTag.Bundles.Credentials.New` and accepts a context, the bundle's ID and an `anthropic.BetaOrganizationClaudeTagBundleCredentialNewParams` value. It sends POST to `/v1/organizations/claude_tag/bundles/{bundle_id}/credentials`, and its return values are `*anthropic.BetaClaudeTagBundleCredential` and an error.

```go
client.Beta.Organization.ClaudeTag.Bundles.Credentials.New(ctx context.Context, bundleID string, params anthropic.BetaOrganizationClaudeTagBundleCredentialNewParams) (*anthropic.BetaClaudeTagBundleCredential, error)
```